# Comparison: general and topic-specific skills in SuperMe

The SuperMe plugin, listed in the Claude marketplace, includes skills whose descriptions state when each should be used. Some descriptions are tied to a particular business topic, while `ask-how-others-handle-this` is written around the kind of question rather than the topic. The table sets that skill beside two topic-specific ones.

| Skill | Meant for when the user... | Casual examples in the listing |
|---|---|---|
| `ask-how-others-handle-this` | asks what to do, how to handle something, whether to do it, or how others have handled it in their business, work or career | "what do you think", "should I" |
| `choose-what-to-build` | is prioritizing features or a roadmap | "what should we build next", "40 feature requests, how do I prioritize", "customer wants a custom feature, build it" |
| `get-customers` | asks how to get customers, launch or grow | "how do I get my first 10 customers", "which channel should we test first", "nobody replies to my cold emails" |

**Where they differ.** The scope of `ask-how-others-handle-this` spans business, work and career, and its sample phrases name no subject at all. The description of `choose-what-to-build` is confined to deciding which features and roadmap items come first. The description of `get-customers` concerns acquiring customers, launching and growing.

**Where they agree.** Each of the three descriptions says that it applies even to a casual question. The examples do not always take the form of a question either: "nobody replies to my cold emails" is a plain statement, and it is still listed for `get-customers`.